The founder of a note-taking startup dislikes the idea of sending people out to a web browser in the middle of a Zoom call just to grant her app access. She asks her engineer whether permission can be given inside Zoom itself.

It can, with the Authorization APIs of the Zoom Apps SDK (`@zoom/appssdk`). `zoomSdk.authorize(options)` triggers In-Client OAuth, an authorization flow with no browser redirect. The app passes a `codeChallenge` and a `state`, and the `onAuthorized` event then fires with `{ code, state }`. The API reference in the Zoom plugin for Claude shows this method and a second one:

```javascript
await zoomSdk.authorize({ codeChallenge: '...', state: '...' });
// onAuthorized event fires with { code, state }

await zoomSdk.promptAuthorize();
```

`promptAuthorize()` takes no arguments and prompts guest or authenticated users to authorize. The engineer reads the `code` from the `onAuthorized` event.